**Naming a server when logging in to the MCP Registry with GitHub**

A developer who plans to prove their identity through GitHub before publishing to the official MCP (Model Context Protocol) Registry has to write the server's name accordingly. The name in `server.json` begins with `io.github.`, continues with the account or organization name, and ends with a slash and the server's own name, as in `io.github.alice/weather-server`. This is a hard requirement of GitHub-based authentication, whose permitted patterns are `io.github.username/*` and `io.github.orgname/*`. The registry is still in preview.